A ski resort's guest assistant works from two uploads: a lift-queue snapshot that is useful for about twenty minutes, and a season guide meant to last five months. The developer wants each upload's lifetime to match, but neither number fits the Files API limits. In the Anthropic PHP SDK (0.43.0 or later, no beta header), `expiresInSeconds` takes a whole number from 3,600 (1 hour) to 7,776,000 (90 days), and the count begins at the upload.

The snapshot therefore gets the one-hour minimum:

```php
use Anthropic\Core\FileParam;

$queues = $client->files->upload(
    file: FileParam::fromString($content, 'queues.txt', contentType: 'text/plain'),
    expiresInSeconds: 3600,
);
```

Five months is beyond the 90-day ceiling, so the season guide can be uploaded without `expiresInSeconds`, which leaves it with no expiry. The value can't be changed later, messages that reference an expired file fail, and expiry isn't a guaranteed-deletion control.